When a plugin at the root of a Claude Code marketplace runs or reads a file from a git submodule and that directory turns up empty after install, the marketplace owner has to make the dependency visible. Writing one complete path into the submodule, somewhere Claude Code can read it, causes Claude Code to fetch all of the repository's submodules for the plugin. A hook command is one suitable place, with a path such as:

```text
${CLAUDE_PLUGIN_ROOT}/vendor/tool/run.sh
```